The mandatory tables in the initiating-coverage skill's quality checklist (Task 5, Anthropic's anthropics/financial-services repository) are seven named tables plus 5-13 additional ones. The named tables are the Page 1 financial summary, a full income statement with 40-50 line items, revenue by product with 20-30 rows, revenue by geography with 15-20 rows, comparable companies with a statistical summary, DCF assumptions, and a scenario comparison.